**Server chart versus sandbox chart after restoring on Kubernetes**

The server chart is the only Helm chart to upgrade straight after a self-hosted Claude Managed Agents database restore on Kubernetes. Run `helm upgrade` on it and leave the sandbox chart alone for now, as upgrading that one starts sandboxes. A failed `helm upgrade` must be fixed before you go on, even when the servers show as ready. Deployments with autoscaling need the two-step "Autoscaled servers" procedure to start stopped servers, which the usual upgrade doesn't do.